The retry policy for Claude Managed Agents webhooks allows up to three delivery attempts for each event at each endpoint. Waits between attempts follow exponential backoff with jitter (random variation in the delay) and fall between 5 and 120 seconds. One exception applies: a response that triggers auto-disable of the endpoint, such as a `3xx` redirect, is never retried. Every attempt carries the same `event.id`, so a handler can recognize repeats.